Yusuf supports a research team that shares datasets and notes in Claude projects. He wants a daily digest of new files grouped by project, but his first draft prints no names at all.

The Claude Compliance API records each upload as `claude_file_uploaded` in the feed at `GET /v1/compliance/activities`. Every such activity has the required `claude_file_id`, a tagged ID like "claude_file_01HX...". The optional `claude_project_id` holds the project ID if the file was uploaded to a project, so it works as the digest's grouping key in Python:

```python
digest.setdefault(activity.get("claude_project_id"), []).append(activity["claude_file_id"])
```

Names are missing because `filename` on this activity is deprecated and no longer populated. The feed carries the object ID instead, and Yusuf resolves the name through the Compliance API using that ID.